**Claude just pulled a PDF through the browser. Can my loop pipe it straight back as text for the next turn?**

*It saves a manual step, and the task is "download the report and summarize it" anyway.*

Put a person in front of that step. With the browser toolset (beta) in the Claude API's Python and TypeScript SDKs, a downloaded file shouldn't be read into the conversation, or run, until a person decides to do so. Have your application hold the file and wait for that decision.

Check the indirect routes as well. If Claude can call other tools, such as a shell or a file tool, keep the download directory out of their reach.